Accessing the data and analyses in the Open Targets Platform, and interpreting them, is the stated purpose of one connector in the Claude marketplace. For that job the connector supplies two things, according to its listing: a purpose-built interface and a set of instructions. It is described as an MCP (Model Context Protocol) integration, is summarised as a platform for drug target discovery and prioritisation, and appears under the name Open Targets.